**I'm new to dev containers and want to add Anthropic's Claude Code feature. I heard it needs Node. Does that mean I have to switch to a Node base image?**

No, a base image with Node.js is only one of three options. The claude-code feature from Anthropic's anthropics/devcontainer-features repository, which installs the Claude Code CLI, needs Node.js and npm in the container, and you can meet that requirement in any of these ways:

1. Start from a base container image that already includes Node.js.
2. Add the Node.js feature to your devcontainer.json.
3. Let the claude-code feature attempt to install Node.js automatically, which is a best-effort step.

You can therefore keep your current image and choose the second or third route.